"Where do I upload my function so Claude can use it?" asks a developer adding a loyalty-points checker to a car wash chain's app.

There is nothing to upload. For a user-defined tool on the Claude API, the implementation never reaches Claude. The model receives only the schema the developer provided and the result the application returned.

Two blocks carry the exchange. When Claude calls the tool, the API response contains a `tool_use` block holding the tool name and a JSON object of arguments, which in this app might be:

```json
{"member_number": "48213"}
```

The application extracts those arguments, runs its own points function, and puts the output in a `tool_result` block on the next request. Claude then works from that returned balance, without seeing the code that calculated it.